Around 80% is where satisfaction with search has hovered for a decade, even as the systems underneath have improved. The rate stays flat because people adjust to what a system can do and bring it harder questions once it handles more. This observation about the search field comes from Genspark CTO Kay Zhu, and Anthropic's customer story on Genspark reports that the company saw that pattern in its own product.